**Decision guide: which Xero plugin tool fits the question?**

The Xero plugin in the Claude marketplace presents its tools by name. This guide sorts some of those names by the kind of question that a person might bring to Claude about data held in Xero.

**Is the question about overall performance or standing?** Look to the financial summary tools. `get_profit_and_loss` names the P&L, `get_cash_position` names cash, `get_financial_position` names the financial position, and `get_top_customers_by_revenue` names the leading customers by revenue.

**Does it concern what the business owes or is buying?** Four tools cover bills, payables (amounts owed by the business) and purchasing: `get_bills`, `get_repeating_bills`, `get_aged_payables` and `get_purchase_orders`.

**Is it about underlying records or reference data rather than a summary?** Five tools belong here. `get_chart_of_accounts` refers to the chart of accounts, the list of accounts in a set of books. `get_bank_account_transactions` refers to transactions on bank accounts. The remaining three are `get_tracking_categories`, `get_contacts` and `get_1099_report_summary`.

**Is it about the organisation itself?** Three names apply: `get_organisation_info`, `get_organisation_financial_year` and `get_connected_organisations`. All three use the British spelling "organisation", with an "s", so a version written with a "z" does not match the listed identifier.

A single request can span groups. Asking for profit and loss "for our financial year", for instance, involves subjects named in both `get_profit_and_loss` and `get_organisation_financial_year`.